`end_turn` and `refusal` are the two Claude API stop reasons that end a Python manual streaming tool loop with nothing executed. The loop gathers tool calls by filtering `response.content` for `tool_use` blocks, then breaks on either stop reason or on an empty list. A refusal can cut a `tool_use` block off mid-input, so calls found in a refused response must not run.

```python
tool_uses = [b for b in response.content if b.type == "tool_use"]
if response.stop_reason in ("end_turn", "refusal") or not tool_uses:
    break
```